**I send my message to a Claude Managed Agents session and then start listening, but I seem to miss the early events. What order should these calls go in? I'm on Python.**

Reverse them: open the stream first, then send. A Managed Agents event stream delivers only events that occur after it opens. The stream-first pattern puts the `send` call inside the `with` block, so the `user.message` goes out while the stream is live, and iteration follows:

```python
with client.beta.sessions.events.stream(
    session_id=session.id,
) as stream:
    client.beta.sessions.events.send(
        session_id=session.id,
        events=[{"type": "user.message", "content": [{"type": "text", "text": "Review the auth module"}]}],
    )
    for event in stream:
        ...  # process events
```

Both methods sit under `client.beta.sessions.events` in the Anthropic Python SDK.